When deciding which tools and data to connect to Claude, the builder of a non-promptable offering (one with product-enforced limits) can apply a simple test: does the task need it? Anything the task doesn't need stays disconnected. Anthropic places this practice under protection against hidden instructions, the directions that files, transcripts, and web pages can carry, alongside its guidance on indirect prompt injection.